**Q: Our gateway expects bearer auth. Can I tell Claude Desktop which auth scheme to use?**

You can, with the gateway auth scheme setting that Claude Desktop v1.3036.0 added on 2026-04-16. For plist or registry deployment, the MDM key is `inferenceGatewayAuthScheme`. It is an enum, and that release gave it four values: `auto`, `x-api-key`, `bearer` and `sso`. For local-file or bootstrap remote configuration, the JSON equivalent is `inference.credential.authScheme`. A gateway that expects bearer auth gets this:

```json
{
  "inference": {
    "credential": {
      "authScheme": "bearer"
    }
  }
}
```

The gateway's address and key are separate MDM keys, the strings `inferenceGatewayBaseUrl` and `inferenceGatewayApiKey`.